# Migration plan: moving a Claude API client from a VM into Kubernetes under SPIRE

A service on a virtual machine calls the Claude API through Workload Identity Federation (WIF), presenting a JWT-SVID, which is a signed token that SPIRE issues for a workload's SPIFFE identity. The service is becoming a pod in the `inference` namespace, and four things change.

**1. Selectors.** A SPIRE registration entry recognizes a workload by runtime selectors. The VM used a host-level selector such as `unix:uid:1000`, or `unix:path`, which needs `discover_workload_path = true` in the agent's unix workload attestor configuration. A pod is typically selected by namespace and Kubernetes service account: `-selector k8s:ns:inference -selector k8s:sa:worker`.

**2. How the entry is created.** `spire-server entry create` with `-spiffeID`, `-parentID` and `-selector` still works. If the cluster runs spire-controller-manager, a `ClusterSPIFFEID` custom resource can declare the entry instead.

**3. Where spiffe-helper runs.** spiffe-helper is the utility that writes the JWT-SVID to a file. On VMs and bare metal it runs as a system service beside the workload, and the two share a directory. In the pod it becomes a sidecar container, with the SPIRE Agent socket mounted into it from the host. The shared directory becomes an `emptyDir` volume with `medium: Memory`, mounted at `/var/run/secrets/anthropic.com` in both containers. Memory backing matters because the token is a bearer credential, and this volume type keeps it from reaching the node's disk.

**4. The token path.** Set this on the application container:

```bash
ANTHROPIC_IDENTITY_TOKEN_FILE=/var/run/secrets/anthropic.com/token
```

The value joins two spiffe-helper settings. The helper places its file under `cert_dir`, here `/var/run/secrets/anthropic.com`, and names it after `jwt_svid_file_name`, here `token`.